`reference.duckdb` is the database of public reference tables used by the fraud-detection skill in the healthcare plugin of Anthropic's GitHub repository anthropics/healthcare. It holds about 32 tables, which the skill's detectors (its deterministic checks on claims) join against the claims under review. Prose policy documents in `policy/` sit alongside it as a second input. One script fetches both the tables and the policy text for a given quarter:

```
node scripts/fetch-reference.js <quarter>
```